When deciding what should make a person ineligible for a trial, a protocol writer can weigh known allergies, other medications or devices used at the same time, and pre-existing conditions or concurrent diagnoses. Also worth weighing are other factors that would harm or raise risk for the participant or close contacts, or prevent full adherence or study completion. The study's design and risk may call for further criteria. These suggestions are in Section 5.2 Exclusion Criteria of the NIH-FDA Phase 2/3 protocol template, included in Anthropic's clinical-trial-protocol skill (anthropics/healthcare).